**Worked example: two lead lists through lead-triage**

These hypothetical runs follow the lead-triage skill of Anthropic's small-business plugin, which scores HubSpot leads and ranks them by a composite score.

*First run: 24 leads, with the top and bottom scores 30 points apart.* The spread reaches the 10-point threshold, so the order counts as a ranking, sorted from highest score down. A volume of 11–30 leads calls for the top 5. With 10 or fewer leads all would appear, and with more than 30 the top 8 would. Each entry carries name, company, score, a one-paragraph talking point and a last activity summary. One lead has no engagement signal from the last 30 days and gets the flag "Engagement signals are stale — approach as cold outreach."

Claude answers briefly in chat and then builds the triage board, an HTML artifact in the house style (`../../shared/artifact-style.md`). It shows scores in mono, one urgency pill per row (good / warn / critical) and a talking-points line under each lead.

The owner accepts call slots for two leads. Claude looks in Calendar for open 30-minute windows in the next two business days, skips any within ±15 minutes of an existing event, and proposes two options for each lead. No event is created until the owner explicitly approves.

*Second run: 8 leads, with scores only 6 points apart.* A gap under 10 points triggers the flat-score path, because a false ranking would send the owner to the wrong person. Claude says the signals are empty, orders the leads by CRM facts, and does not present a ranking. The board states this too, and its pill colors turn neutral.